A 400 comes back from the Claude API when the input ends with an assistant turn and the model is Claude Haiku 5.5, Sonnet 4.6+, Opus 4.6+, Mythos 5/5.1/5.2 or Fable 5/5.1/5.2. Those models don't support that technique, which is called prefilling the assistant message. In code written with the Anthropic C# SDK, the cause is an `AssistantMessageParam` in the last position of the input. The fix is to remove it and use structured outputs instead, set with `OutputConfig.Format`.